A security engineer at a game studio has a long list of exposed but unused code in a multiplayer server and one sprint to spend on it. The list includes a version banner, an admin debug page, and a packet decoder that runs before players log in.

The Claude Security plugin's Default Attack Surface Reduction stage gives Claude a rule for ordering such a list: prioritize candidates by code complexity times exposure. A candidate is code reachable in the default configuration but unused by any default functionality.

The rule puts pre-auth 0-click parsing code first. Pre-auth means an unauthenticated attacker can reach the code, and 0-click means no victim action is needed. If the packet decoder requires no action from a player, it matches that description and goes ahead of the banner and the debug page.